Tomás is designing the event types for a browser executor that lets Claude work through a supplier portal. His draft has a dozen home-made labels, such as "popup seen" and "file arrived", and he wants to know which ones he can pass back after a browser action.

The Claude Messages API defines exactly four. They go in the `state_changes` array of a `browser_state` block, which describes the caller's browser after a browser toolset member call and travels in the `tool_result` content. Each entry's `type` is one of these:

- `tab_opened`: the call opened a tab that is still open when the call ends.
- `download_started`: a file download began during the call.
- `download_completed`: a file download finished during the call.
- `download_failed`: a file download failed or was cancelled during the call.

Tomás maps "file arrived" to `download_completed` and drops labels that match none of the four.